**Two ingredients that open a browser session with Claude**

Getting browser calls out of the Claude API takes a task and a tool declaration. The task is a user message about webpages, for instance "Open example.com/docs and tell me how to get started." The declaration is one object in `tools`:

```json
{ "type": "browser_toolset_20260801" }
```

That object turns on the browser use tool. It need not be the only tool in the request, since other tools are optional companions. Supported models include `claude-opus-5-6` and `claude-sonnet-5-6`. The browser itself is one that your application operates.